Claude's Files API has left beta and, as a rule, takes no beta header. A single case breaks the rule. When `files.list` is filtered by `scope_id`, which produces a session-scoped file listing for Claude Managed Agents (beta), the request requires `managed-agents-2026-04-01`. The Anthropic SDK's `client.beta.files` namespace does not add that value, so the caller has to supply it explicitly.